**Q: Ever since we limited our machines to Bedrock with `allowedProviders`, Cowork in Claude Desktop won't start. What's the connection?**

When Cowork runs on the user's machine and is signed in to claude.ai, it is treated as the `"anthropic"` provider. A machine list without that value, such as `["bedrock"]`, causes Cowork to be refused at start. Adding the entry lets it launch:

```json
{
  "allowedProviders": ["anthropic", "bedrock"]
}
```

There is a trade-off. Once `"anthropic"` is present, the list also admits direct Anthropic sessions, not just Cowork. Pairing it with `forceLoginMethod` or `forceLoginOrgUUID` restricts the sign-in as well. The managed `allowedProviders` key requires Claude Code v2.1.285 or later.